The book of record, in the `/pre-meeting` skill of Anthropic's Claude for Financial Advisors plugin, is the system that the advisor names to supply figures that both the custodian and the portfolio platform report. Because the two overlap, the skill divides the custodian's schema into a shared group and a custodian-only group. The advisor is asked once, and the shared group comes only from the system named. As a result, one system's balances and holdings never sit beside the other's in the prep doc.